**I assume the /draft-response template for turning down a feature request keeps the reason vague so nobody gets upset. Is that right?**

No. In Anthropic's customer-support plugin, the `/draft-response` template for a feature request you won't build calls for an honest, respectful statement of the primary reason. Its sample reasons are that the feature serves a narrow use case or that it conflicts with the architecture direction.

The reply first acknowledges why the capability would be valuable for the customer's use case, then says it "isn't something we're planning to build in the near term." After the reason, it lists alternative approaches and a workaround or integration if one applies, notes that the request is documented in the feedback system, and asks whether any alternative would work for the team.